**Q: My key lists pending requests for bigger Claude Enterprise spend limits but can't reject any. What's missing?**

The key needs `write:spend_limits`. In the Spend Limits API, reading members' increase requests falls under `read:spend_limits`, while approving or denying them falls under `write:spend_limits`. An Enterprise Admin API key that both lists and rejects requests holds the two scopes together.

Each scope does more than handle requests. `read:spend_limits` also shows the spend limit that applies to each member, which helps when weighing a request. `write:spend_limits` also sets or clears per-user spend limits directly, so adding it gives the key more than approve and deny. Ask the primary owner for these scopes, because organization owners can select only Compliance API scopes.